A platform engineer adds handling for a new kind of event to a bug-fixing server and asks what happens to her code if the process restarts halfway through a fix. In the Sentry autofix quickstart in anthropics/claude-quickstarts, the answer lies in `drive()`, the function that follows a Claude Managed Agents session. It is one code path for a first connect, a reconnect and a restarted host: it opens the stream, replays `events.list`, then tails new events. Her handler can therefore meet events that were already processed. The design rules require new event handling to be idempotent against replay, meaning a repeated event must not repeat its effect. The model to copy is the `answered` set, which keeps a tool call from being answered twice.